A wedding-planning startup keeps a spreadsheet with clouds as rows and two columns, "chat calls" and "hosted agent." The founder asks the developer to mark where handling for declined requests applies, and he has ticked both columns everywhere.

Most of the second column's ticks are wrong. The feature is classifier refusals: a safety classifier declines, and the response holds no answer or a partial one. Amazon Bedrock, Amazon Bedrock (bedrock-runtime), Claude Models on Google Cloud (Anthropic managed and Google managed) and Microsoft Foundry (hosted on Anthropic or on Azure) list them for the Messages API only. Managed Agents appears for just two platforms, the Claude API and Claude Platform on AWS, and in beta on both.

The corrected sheet ticks "chat calls" on every row and "hosted agent" on two. For the Messages API calls, the app checks whether `stop_reason` is `refusal` before reading content.